**Which products can appear when I look at artifact analytics for my organization?**

Four values occur in the `product` dimension of the Claude API's organization analytics `/artifacts` endpoint: `chat`, `claude_code`, `cowork` and `chat_cowork_unified`. These are the surfaces that create artifacts. The value `chat_cowork_unified` refers to Chat and Cowork unified, in which Cowork's features run inside claude.ai chat.

The full set of product names used on the connector analytics endpoint, `GET /v1/organizations/analytics/connectors`, has a fifth entry, `office_agent`. You will not see it on `/artifacts`. If you share one product legend across several analytics reports, expect the Office Agent category to stay empty in the artifacts report.